Jonas manages three apartment buildings. He keeps a Monday alarm on his phone to ask Claude for a maintenance summary, and his requests about the three buildings blur together, so he keeps re-explaining which one he means.

Claude Cowork, available on paid Claude plans, has a feature for each annoyance. Scheduled tasks run either on demand or automatically on a cadence that the user chooses. Jonas can set the maintenance summary to run weekly and delete the alarm, or run it on demand before an owners' meeting.

Projects handle the blur. A project groups related tasks into a workspace with its own files, context and memory. With one project per building, the leases, notes and retained context for each property stay with that property's tasks. Scheduled tasks answer when work runs, and projects answer which work belongs together.